A systems administrator at a midsize retailer skims Anthropic's product updates to decide which ones need her attention. One says that companies can choose the models shown in Claude Code and display their negotiated prices. Her company has a Team account, and she wants to know whether the update concerns her role and her plan.

It does on both counts. Anthropic's changelog entry "Organizations can curate Claude Code's model list and show contracted prices" names IT and admins as its department and lists three account types: Team, Enterprise, and API. The entry covers two settings. `modelPicker` curates the models that developers see under `/model` with an ordered, labeled set. `modelPricing`, a managed setting, makes `/cost`, the status line, and telemetry use contracted rates instead of list price.